`Tool` is the interface in the Model Context Protocol (MCP) 2026-07-28 schema that defines one tool a client can call. A server publishes these definitions in reply to a `tools/list` request: the result, a `ListToolsResult`, has a `tools` field holding an array of `Tool` objects. Each object describes a single callable tool, as in this entry:

```json
{
  "name": "calculate_sum",
  "description": "Add two numbers",
  "inputSchema": {
    "type": "object",
    "properties": {
      "a": { "type": "number" },
      "b": { "type": "number" }
    },
    "required": ["a", "b"]
  }
}
```